A backend engineer asks Claude Code to publish a shareable page summarizing a refactor and finds that the option isn't available, although a friend at another company does this regularly. The engineer's organization has zero data retention (ZDR) for Claude Code.

That configuration explains the difference. The shareable page is a Claude artifact, and for organizations with ZDR for Claude Code, artifacts aren't available in Claude Code. They are available in chat and Cowork, so the engineer can build the summary there, keeping in mind that those artifacts aren't covered by ZDR.

Customer-managed encryption keys (CMEK) are a different configuration with a different outcome: artifacts are available to organizations that use CMEK.